Claude Duet, Anthropic's agent that works in a user's connected apps, was built on three principles that guide its behavior. First, the user's information, and what other people share in those connected apps, is handled with discretion, using a new classifier that checks messages Claude Duet drafts before they go out. Second, the user stays in control of what it does on their behalf. Third, it is designed not to see the passwords entered in its sign-in form, browser cookies, or the sign-in tokens for connected apps.